Sending a prompt from a Model Context Protocol (MCP) server to Claude means reshaping its messages into Claude API message format. Each Anthropic SDK with client-side MCP helpers has a function for this. TypeScript offers `mcpMessages(messages)`, C# offers `BetaMcp.Messages(messages)`, and Java offers `BetaMcp.mcpMessages(messages)`. Go uses `mcp.ToMessage(message)`, PHP uses `BetaMcp::message($message)`, and Ruby uses `Anthropic::Mcp.message(message)`. In Python, import `mcp_message` from `anthropic.lib.tools.mcp` and call `mcp_message(message)`.